**Q: New to MCP here. Could someone show me a complete tool call message as it goes over the wire?**

Here is a full `tools/call` request for Model Context Protocol (MCP) version 2026-07-28. It asks the server to run a tool named `get_weather` for New York:

```json
{
  "jsonrpc": "2.0",
  "id": "call-tool-example",
  "method": "tools/call",
  "params": {
    "_meta": {
      "io.modelcontextprotocol/protocolVersion": "2026-07-28",
      "io.modelcontextprotocol/clientInfo": {
        "name": "ExampleClient",
        "version": "1.0.0"
      },
      "io.modelcontextprotocol/clientCapabilities": {}
    },
    "name": "get_weather",
    "arguments": {
      "location": "New York"
    }
  }
}
```

Inside `params`, the `_meta` object states the protocol version, identifies the client as `ExampleClient` 1.0.0, and gives an empty capabilities object. The `name` field selects the tool, while `arguments` supplies its input, in this case a single `location` value.